**`/doctor`, `/config` and `/terminal-setup` in Claude Code 2.1.116**

Three slash commands changed in Claude Code 2.1.116 (April 20, 2026). `/doctor` could be opened while Claude was responding, without waiting for the current turn to finish. `/config` search began matching option values, so searching "vim" found the Editor mode setting. `/terminal-setup` began configuring the editor's scroll sensitivity, for smoother fullscreen scrolling in VS Code, Cursor and Windsurf terminals.